**Read-only Cowork tasks and the bundled model catalog in Claude Desktop**

Cowork tasks that remained in the sidebar but opened read-only were the result, from Claude Desktop v2.37337.1 (released 2026-10-13), of `coworkTabEnabled` being `false`; such tasks had disappeared before. In that same release, a picker that drew its names, descriptions and effort options from the catalog shipped inside the app was the result of `modelCatalogEnabled` being `false`.